**Is there a cheat sheet of shortcuts inside Claude Code? I was told to press `?`, but it just typed a question mark.**

You most likely had text in the prompt already. In Claude Code, `?` toggles the shortcut help panel only when the input is empty. Once the input contains any text, the key inserts a literal `?` character, which lets you end a question normally.

To see the panel, start from an empty prompt and type `?`. If you have a draft you want to keep, press `Ctrl+S` first to stash it and clear the prompt; pressing `Ctrl+S` again on an empty prompt restores the draft.